**Can Claude Opus 5.5 produce more than 128K tokens in one response?**

*I've always treated 128K as the hard output ceiling. Is there any way past it for very long generation jobs?*

There is, in beta. The 128K figure is the synchronous Messages API limit. Send the work through the Message Batches API with the beta header `output-300k-2026-03-24`, and Claude Opus 5.5 supports up to 300k output tokens. Both conditions apply: the batch route and the header.

That header also enables 300k batch output on these models:

- Claude Opus 5
- Claude Opus 4.8
- Claude Opus 4.7
- Claude Opus 4.6
- Claude Sonnet 5.5
- Claude Sonnet 5
- Claude Sonnet 4.6
- Claude Haiku 5.5